**Q: We never turned on the import wizard for Claude Desktop in third-party mode. That means no old sessions can get imported at all, right?**

That isn't quite right. Besides the import wizard, Claude Desktop on third-party (3P) can automatically import sessions from an earlier third-party configuration on the same computer, and the wizard's settings don't govern that.

Two settings under `claudeAiImport` in the managed configuration shape the wizard: `enabled` turns it on, and `allowedOrganizationUuids` limits which claude.ai organizations users may import from. Neither one affects the automatic import of earlier third-party sessions. Leaving `enabled` off or setting an organization list therefore restricts the wizard, but it doesn't stop sessions from an earlier third-party configuration from being imported automatically.